**Code review: a Go handler for linked billing refusals on `/v1/messages`**

This handler uses the Anthropic Go SDK to bill customers through linked billing (Claude Platform OAuth, beta). The `notify` and `diagnose` functions are the team's own.

```go
var apiErr *anthropic.Error
if errors.As(err, &apiErr) {
    switch apiErr.ErrorCode() {
    case "linked_organization_spend_limit_reached":
        notifySpendLimit()
    case "user_profile_billing_not_authorized":
        diagnoseConnection()
    }
}
```

**Check `StatusCode` first.** Go has a single type, `*anthropic.Error`, for every HTTP status. Other SDKs split by status, with each class covering all errors of that status: `PaymentRequiredError` for `402` and `PermissionDeniedError` for `403`, named `PaymentRequiredException` and `PermissionDeniedException` in Java and PHP, `AnthropicPaymentRequiredException` and `AnthropicForbiddenException` in C#, and prefixed `Anthropic::Errors::` in Ruby. In Go, branch on `apiErr.StatusCode`, then read `ErrorCode()`.

**Errors without a code fall through.** On `/v1/messages` the code sits in `error.details.error_code`, but the linked billing `401` and `503` errors carry none. Match those on status and `error.type`. The request ID for the log is in the `request-id` header.

**Pair the two profile codes.** A request whose problem fits both `user_profile_billing_not_authorized` and `user_profile_not_billable` can receive either. A wrong credential sent for a customer who also isn't linked is one such case. Put both in one `case`, and have the diagnosis check the other code's causes when the first set explains nothing.

**Streaming is uncovered.** `linked_organization_billing_unavailable` can also arrive inside a streamed reply, so the streaming path needs handling for it.

For teammates on other languages, the accessor is `error_code`, spelled `errorCode` in TypeScript, `ErrorCode` in C#, `errorCode()` in Java and `getErrorCode()` in PHP.